**Q:** Brought in Claude Science app projects from my second account. Projects arrived, but Claude's memories about me didn't. Why?

**A:** That is expected when the work comes from a different account or organization. If you add work from the standalone Claude Science app to a Claude account or organization other than the one it was made with, three things stay behind: memories about you, websites you allowed, and skills you published.

To add your memories, sign in to the account and organization you used them with, then add them at claude.ai/move-claude-science. The same goes for allowed websites, which can be added on Pro, Max, or Ultra. If your organization has HIPAA compliance enabled, memories don't come over at all.